A purchasing manager reviewing last week's sourcing sees that the software favored one vendor, and he asks whether that counts as the company having chosen. Under the supplier-bid contract in the claude-for-manufacturing plugin, it does not.

A choice is captured in the selection record. There is one per sourcing event, and it is written when the buyer tells the `supplier-quote-request` skill which bid they chose. The contract puts the division of roles in one sentence: "The buyer decides; the skill records it." A recommendation is never a selection record.

So a vendor that the skill recommended has not been selected until the buyer says so. When the buyer does decide, the record keeps what the skill recommended in `recommended_bid_refs`, so a decision against the recommendation stays visible, and `follows_recommendation` notes whether the two agree.